Margit designs document templates for a private bank. An analyst has asked her to match the block of basic facts at the top of a generated company summary, so she needs to know which item goes where.

The block is the Company Header of the Equity Research Tear Sheet, defined in the S&P Global plugin's tear-sheet skill in the GitHub repository anthropics/financial-services. It is a compact key-value block rendered as a two-column borderless table, following the skill's global style config.

The left column identifies the company with its ticker (and exchange), sector / industry and HQ. The right column carries the market data: stock price, 52-week range, market cap, EV (enterprise value), shares outstanding and beta. It is the first section in the sheet's priority order, and its data comes from Query 1, the profile and market data query.